Context editing's model support spans five families. This beta feature, which clears selected content from conversation history, works with:

- **Opus:** `claude-opus-5-6`, `claude-opus-5-5`, `claude-opus-5`, `claude-opus-4-8`, `claude-opus-4-7`, `claude-opus-4-6`, `claude-opus-4-5-20251101`
- **Sonnet:** `claude-sonnet-5-6`, `claude-sonnet-5-5`, `claude-sonnet-5`, `claude-sonnet-4-6`
- **Haiku:** `claude-haiku-5-5`, `claude-haiku-4-5-20251001`
- **Fable:** `claude-fable-5-2`, `claude-fable-5-1`, `claude-fable-5`
- **Mythos:** `claude-mythos-5-2`, `claude-mythos-5-1`, `claude-mythos-5`, `claude-mythos-preview`

Requests to any of these Claude models enable the feature with the beta header `context-management-2025-06-27`.